# Checklist: after saving a plugin that Claude created

You have used Create with Claude in claude.ai or the Claude desktop app, and the new plugin, with its skills, commands, and connectors, is saved. Work through this list before depending on it.

**Inspect**

- [ ] Go to the your plugins page (claude.ai/customize/plugins/yours) and select the new plugin.
- [ ] Read every skill, command, and connector it contains. Claude wrote the skills and commands from your description, so confirm that they match what you meant.
- [ ] If a connector is bundled, sign in to it. The plugin's own page is where you do this.

**Try it**

- [ ] Open a chat, or a Cowork task if you are in the desktop app.
- [ ] Send a real request of the type the plugin was built to handle.
- [ ] Compare the response with the plugin's skills and check that Claude follows them.

**Know its reach**

The plugin is tied to your account within the organization where you made it. It's available in your chats and in Cowork, and Claude Code has it as a synced plugin.

**If you don't want it active**

Both controls are reached by opening the plugin from the your plugins page, and the labels vary:

| Goal | Control |
|---|---|
| Disable the plugin | Turn off its toggle, or select **Disable** in its menu, whichever the page shows |
| Delete it from your account | Select **Remove** or **Delete** in its menu, whichever the menu shows |